**Four thinking types, four Booleans**

Four thinking types are reported for every model that the Anthropic Terraform provider lists through its `anthropic_models` data source. They are `adaptive`, `between_tools`, `disabled` and `enabled`, and each gets its own nested attribute with a read-only Boolean called `supported`. A configuration that wants to know which types a given model accepts reads those four values, which are grouped under `items.capabilities.thinking.types`.

```text
items.capabilities.thinking.types
  adaptive       -> supported (Boolean)
  between_tools  -> supported (Boolean)
  disabled       -> supported (Boolean)
  enabled        -> supported (Boolean)
```